# Design note: database connections for self-hosted Claude Managed Agents servers

This note plans PostgreSQL access for several self-hosted Claude Managed Agents servers in an environment that has a connection pooler running in transaction mode. Every setting here applies only with `store.backend: postgres`.

## Connection strings

The required string is `store.database_url`. Three more strings fall back to its value when they are unset:

| Setting | Used for |
| --- | --- |
| `store.control_database_url` | The server's own upkeep connections, such as its heartbeat |
| `store.listen_database_url` | The single connection that listens for notifications |
| `store.migrate_database_url` | The server's `migrate` command |

A transaction-mode pooler can carry neither the listen connection nor the migrate connection. If `store.database_url` points at such a pooler, both would inherit that address, so we give each a string that avoids it.

## Roles

Our migrations run under a different database role from the one that the servers use. We therefore put the servers' role in `store.migrate_grant_to` (`CMA_STORE__MIGRATE_GRANT_TO`), and every migration then grants that role the privileges it needs. A Kubernetes deployment expresses this through the chart's `migrate.grantTo` value instead.

## Pool size

`store.pool_max_conns` (`CMA_STORE__POOL_MAX_CONNS`) is a ceiling for one server's pool. At the default of `24`, three servers' pools could together open up to 72 connections. The lowest accepted value is `4`.

## Streaming delay

A client can stream a session from one server while a different server records an event in it. Each server asks the database for the newest events in the sessions that its clients are streaming, once per `store.event_poll_interval`. With the default of `25ms`, an event from another server waits roughly 25 milliseconds at most before it reaches the stream.